**Q: Fields in Claude Code mods are single-line only, right? I wanted a box for a commit message and assumed I'd have to give up.**

One line is just the default. Set `rows` to 2 or more on an `Input` and it holds several lines, which suits a note or a commit message:

```javascript
Input({
  key: 'note',
  label: 'Note',
  placeholder: 'Write a note',
  rows: 4,
  onSubmit: noop,
})
```

`noop` is a placeholder for your own callback. Two conditions apply. First, `rows` requires Claude Code v2.1.301 or later, and on earlier versions the field holds one line. Second, it depends on the app: the terminal and the Desktop app draw the rows, while in the VS Code extension the field still holds one line.